Testers keep filing an odd bug against Samir's translation app: they press Stop, and a moment later the translated text pops up anyway, sometimes crashing the screen. The app is a Model Context Protocol (MCP) client, and it only happens on slow connections.

This is a race condition, where two messages cross in transit. MCP version 2026-07-28 notes that, because of network latency, a cancellation notification (`notifications/cancelled`) may arrive after processing has completed, and potentially after a response has already been sent. Both client and server MUST handle these races gracefully.

For Samir's side, the client SHOULD ignore any response to the cancelled request that arrives afterward. He records which request IDs he has cancelled and discards late responses carrying those IDs. The server, for its part, MAY ignore a cancellation for work already completed.